A maintainer opens a large pull request to Anthropic's Python SDK and finds three oddities. An option appears on a route where it has no effect, a list is duplicated "just in case", and a child class hands itself to its parent's constructor.

All three are design mistakes in the `CLAUDE.md` guide of anthropics/anthropic-sdk-python. A parameter that does nothing on one path should not be exposed there, because callers will assume it works. A defensive copy needs a reason: check whether it is needed, keep it only when the mutation it prevents can be named, and pin that with a test.

Passing the subclass into `super().__init__()` is the third. To learn which members a subclass overrode, the guide says to mark the base implementations with a small decorator or a private attribute and filter on that. The maintainer requests those three changes.